**I've got an Admin API key for our org. I assume I just pass it in the curl call to make a federation rule?**

No, Admin API keys are not accepted by the Claude API's Create Federation Rule endpoint. It requires an OAuth access token with the `org:admin` scope, which you get from `ant auth login --scope org:admin` or from a workload identity federation rule. Send that token as a bearer credential, along with the content type and version headers:

```bash
curl https://api.anthropic.com/v1/organizations/federation_rules \
    -H 'Content-Type: application/json' \
    -H 'anthropic-version: 2026-10-21' \
    -H "Authorization: Bearer <token>" \
    -d '{ ... }'
```

Replace `<token>` with the `org:admin` OAuth access token and `{ ... }` with the JSON body describing the rule. With an OAuth token you can manage rules whose `oauth_scope` is `workspace:developer` or `workspace:inference`; other scopes may need a Console session.